INC-2009, a fictional test fixture in Anthropic's oncall-kit repository, depicts a silent failure in continuous integration (CI). Jordan Lee reports that the trunk build "finished suspiciously fast" and that whole test suites look skipped, adding "no alert fired that I can see." Dan Kovac investigates and gives the root cause as a skip-filter over-match, meaning the filter for skipping tests matched more than it should have. He notes that this is the third occurrence. The fix he names is a revert, which he asks Jordan to carry out.